**Will my MCP client automatically hear about it when a server adds or removes prompts, or is there something I have to set up?**

There is setup on your side. In Model Context Protocol (MCP) specification version 2026-07-28, your client opens a `subscriptions/listen` stream with `promptsListChanged: true`. When the list of available prompts changes, a server that declared the `listChanged` capability SHOULD notify clients that have opened such a stream:

```json
{
  "jsonrpc": "2.0",
  "method": "notifications/prompts/list_changed",
  "params": {
    "_meta": {
      "io.modelcontextprotocol/subscriptionId": "listen-1"
    }
  }
}
```

This example notification carries `io.modelcontextprotocol/subscriptionId` in `params._meta`, with "listen-1" as the sample value. The expectation applies to servers that declared `listChanged`, and it is a SHOULD rather than a MUST. After receiving the notification, the client can send `prompts/list` again to get the updated prompts.